Running the Claude Customer Support Agent quickstart with nothing but its chat area, or with a single sidebar, is a matter of picking a script, since the scripts set the appropriate environment variables before the app runs or builds. A chat-only layout without sidebars uses `npm run dev:chat` or `npm run build:chat`. The left sidebar alone uses `npm run dev:left` or `npm run build:left`, and the right sidebar alone uses `npm run dev:right` or `npm run build:right`. All six are defined in `package.json`.

```bash
npm run dev:chat
npm run build:chat
```